`openStream` and `sendMessage` in this TypeScript sketch are application helpers for a Claude Managed Agents session: the first opens the SSE (Server-Sent Events) connection and the second sends a user message.

```ts
const stream = await openStream(sessionId);
await sendMessage(sessionId, "Summarize the README");
await sendMessage(sessionId, "Actually also check the CONTRIBUTING guide");
await sendMessage(sessionId, "And compare the two");
```

None of the sends waits for the agent's reply. The server queues the three messages, the agent processes them in order, and reading `stream` shows one coherent turn that responds to all of them. A session stopped at `budget_reached`, or at `requires_action` (usually excepting async tools), would reject these messages with a 400.